**Claude for Excel: what it is**

Claude for Excel brings Claude directly into spreadsheet work. It appears as a sidebar and can read the whole workbook: every tab, every formula and every relationship between cells. With that view, it helps a user understand what the workbook contains, fix what is broken and extend it with new calculations. Requests are written in plain language. Claude for Excel is available on all paid plans.